**Which field to read for git information in a Claude Code status line**

Claude Code passes your status line script a JSON object on stdin, and its repository details are spread over several objects, each with its own condition for appearing.

**To name the directory or project**, use `workspace`. It holds `current_dir`, `project_dir`, `added_dirs`, `git_worktree` and `repo`. It sits beside other grouped objects: `model` (`id` and `display_name`, such as `"claude-opus-5-5"` and `"Opus"`) and `cost` (`total_cost_usd`, `total_duration_ms`, `total_api_duration_ms`, `total_lines_added`, `total_lines_removed`).

**To name the repository**, use `workspace.repo`, with its `host`, `owner` and `name`. You get it only inside a git repository that has an `origin` remote configured.

**To flag any linked git worktree**, meaning one created with `git worktree add`, use `workspace.git_worktree`. It exists only when the current directory is inside a linked worktree.

**To describe a Claude Code worktree session**, use the top-level `worktree` object: `name`, `path`, `branch`, `original_cwd` and `original_branch`. It is present only while the session is in a worktree session. For hook-based worktrees, `branch` and `original_branch` may be missing even though the object is there.

**To show review status**, use `pr`. Claude Code includes it only while it finds an open pull request or GitLab merge request for the current branch, and takes it out once the request merges or closes. Merge request data requires Claude Code v2.1.234 or later. Test `pr.review_state` and `pr.kind` individually, since either may be absent on its own when `pr` is present.